**Our gateway seems to be blocking web search in Claude Desktop for a few Claude for Government users. What do I ask the network team for, and is there evidence I can give them?**

Ask them to allow the web search traffic to your Claude for Government host for the affected users. The connection runs over HTTPS, and a firewall or secure web gateway that filters by application may be labeling it Model Context Protocol (MCP) traffic. For evidence, collect each user's `main.log`, the Claude Desktop log file. It records every failed attempt, along with any block page that the network returned. Once the traffic is allowed, have the user select **Connect** next to **Web Search**, or restart the app.